An architecture firm's engineers spend most of their calls showing drawings to one another, and Tomas, the in-house developer, has been asked to sketch a Mac app that suits this way of working. He needs several people visible at once and an interface built around shared content. The macOS Video SDK scenarios in the Zoom plugin for Claude describe this as the pro desktop collaboration client, the first of five scenarios. It has two traits: a multi-pane participant layout with advanced controls, and a desktop-focused UX (user experience) for share-heavy sessions, meaning sessions where participants share a great deal of content. Both match the firm's calls, so Tomas can write them down as his two design requirements. The Zoom plugin is partner-built and lives in the anthropics/knowledge-work-plugins GitHub repository.